Before letting an assistant work in her email and other apps, a freelance translator asks what rules are meant to guide its behavior.

Anthropic built Claude Duet, its agent that works on a user's behalf, on three principles. The first is discretion: the user's information, and what other people share in connected apps, is handled with care, using a new classifier that checks messages Claude Duet drafts before they go out. This principle covers what the translator's clients write to her as well as her own details. The second is control: she stays in control of what Claude Duet does on her behalf. The third concerns credentials: Claude Duet is designed not to see passwords entered in its sign-in form, her browser cookies, or the sign-in tokens for her connected apps.